**Running `hillclimb`: an approval step ahead of any cost**

`hillclimb` belongs to the Claude API skill and tunes a workload empirically. It tries candidate changes, such as a different effort level, another Claude model or an edited prompt, and scores each one on an evaluation set to find a setup that is cheaper or more accurate. The command opens by asking four questions. It then lays out a plan and pauses. Spending starts only once the user has approved that plan.